**We're an AWS shop with three ways to reach Claude. If our agent runs on Managed Agents, which of them lists classifier refusals for it?**

Claude Platform on AWS is the one, and the status there is Beta. Amazon Bedrock and Amazon Bedrock (bedrock-runtime) list classifier refusals for the Messages API alone. Looking outside AWS gives the same result: Claude Models on Google Cloud and Microsoft Foundry also list only the Messages API. A classifier refusal occurs when a safety classifier declines a request, ending the response before any output or partway through it. In Managed Agents, as in the Messages API, the feature is always on.